**Salesforce beta MCP server: retirement date**

Salesforce's beta hosted MCP server, recognizable by a URL that ends in `headless-360`, is retired by Salesforce on March 8, 2027. An organization that gave Claude Desktop access to its Salesforce records through this beta server should switch to the current hosted server before that day. The switch involves a new Consumer Key from the Salesforce org, updated marketplace and managed MCP server entries, and a new plugin that each user installs and connects.